**Reference: who is emailed when spend stops requests on Claude Platform on AWS**

Three monthly thresholds can halt API traffic on Claude Platform on AWS. The tier cap comes with your usage tier. The organization and workspace spend limits are values you choose below that cap, in US dollars at list prices.

| Threshold reached | HTTP status | Notice goes to | AWS Marketplace sign-up address notified? | Ends early when |
| --- | --- | --- | --- | --- |
| Tier cap | 429 | Organization **Email recipients** | Yes | The organization moves up a tier |
| Organization limit | 400 | Organization **Email recipients** | No | The limit is raised or removed |
| Workspace limit | 400 | Workspace **Email recipients**, or the organization's if none are set | Yes | The limit is raised or removed |

Left alone, each stop lifts at 00:00 UTC on the first day of the next month.

**Recipients come first.** A limit requires one email recipient at minimum. An address listed in **Email recipients** under **Organization limit** meets the requirement for both kinds of limit. For a workspace limit, an address under **Workspace limits** is sufficient by itself. You can't choose a role such as all admins as a recipient on Claude Platform on AWS, so enter addresses.

**Then set the amount.** This takes the Claude Console Admin role:

1. Open `platform.claude.com/spending/spend-limits`.
2. Add the recipient.
3. For the whole organization, work under **Organization limit**. For one workspace, choose it from the dropdown menu under **Workspace limits**.
4. Beside **Monthly spend limit**, click **Set limit** or **Adjust limit**.

The organization limit is the only stop that skips the sign-up address, so add that address to the organization's **Email recipients** if its owner should hear about it.